The computer use tool on Claude Platform, which gives Claude screenshot, mouse, and keyboard control of a desktop, is eligible for HIPAA readiness. It is also eligible for zero data retention, where restrictions apply to Covered Models. Both eligibilities apply to the same endpoint: Messages API requests to `/v1/messages` that use the `computer` toolset or tool.